**Can I jump into a Managed Agents session that's already running?**

*My app started a session and it seems to be waiting on something. I'd love to peek in from my terminal and maybe nudge it along.*

The `ant` CLI has a beta command for that, `ant beta:sessions connect <session-id>`:

```sh
ant beta:sessions connect sesn_011CZkZAtmR3yMPDzynEDxu7
```

Your terminal attaches to the existing session, loads the transcript so far, and keeps following new activity live. You can also step in three ways: send the agent a message, interrupt it, or allow or deny a tool call that is paused for approval. If a pending approval is what stalled your session, you can answer it there.